Sandbox code that reads a session, archives an agent, or deletes an environment is not hit by the restricted-call errors, provided its key belongs to the session's organization. Reads and archives of agents, sessions, environments and deployments are untouched, along with deletion of sessions and environments. The same holds for reading or deleting session resources and for reading, archiving or deleting vaults and vault credentials. These are among the Claude API calls that the `limited` cloud sandbox errors in Claude Managed Agents (beta) do not affect.